**How to print a run log from code execution results in Go**

Code execution is a server-executed tool on the Claude API, as web search is. Your program reads its results out of the response, whereas bash and text editor are client-executed and leave the `tool_use` for your code to handle. These steps use the Anthropic Go SDK.

1. Send the request on `client.Messages.New` with `CodeExecutionTool20260521Param`, which is non-beta.
2. Expect `BashCodeExecutionToolResultBlock` in the response. Test `b.Content.Type` first, since `b.Content` is a union.
3. Also handle `CodeExecutionToolResultBlock`. Output can take this form when some other tool in the request names code execution in its `AllowedCallers`, which is the default for `web_search_20260209` and later.

```go
for _, block := range response.Content {
    switch b := block.AsAny().(type) {
    case anthropic.BashCodeExecutionToolResultBlock:
        if b.Content.Type == "bash_code_execution_result" {
            fmt.Println("stdout:", b.Content.Stdout, "exit:", b.Content.ReturnCode)
            for _, output := range b.Content.Content {
                fmt.Println("file:", output.FileID)
            }
        } else {
            fmt.Println("error:", b.Content.ErrorCode)
        }
    case anthropic.CodeExecutionToolResultBlock:
        switch b.Content.Type {
        case "code_execution_result":
            fmt.Println("stdout:", b.Content.Stdout, "exit:", b.Content.ReturnCode)
        case "encrypted_code_execution_result":
            fmt.Println("exit:", b.Content.ReturnCode, "stderr:", b.Content.Stderr)
        default:
            fmt.Println("error:", b.Content.ErrorCode)
        }
    }
}
```

The inner loop logs generated files: `b.Content.Content` lists what Claude wrote, with a single `FileID` per file. The second case reflects one limit. `Stderr` and `ReturnCode` are available on a `CodeExecutionToolResultBlock`, but an encrypted result has no readable `Stdout`, so the log line omits it.